**Q: A colleague told me Kindora Funder Discovery only covers a few thousand big foundations. True?**

No, the stated coverage is much larger. According to its listing on the Claude marketplace, the Kindora Funder Discovery plugin lets users search more than 168,000 foundations, a figure the listing writes as "168,000+". The same description names two further activities: analyzing giving patterns and exploring millions of grant records. All three are done directly from Claude. These numbers are the listing's own claims about the plugin, and for grant records it says only "millions" without giving an exact count.